Claude Enterprise Analytics API access is restricted to Claude Enterprise organizations; no other plan offers it. Within those organizations it reports the Claude Code activity of claude.ai users, meaning people who sign in with their subscription. That fills a gap left by the separate Claude Code Analytics API, which does not return subscription-plan usage. The two also authenticate differently: the Enterprise API takes an Analytics API key, whereas the Claude Code Analytics API relies on Admin API credentials.